A command timeout is required in any complete implementation of the Claude API bash tool, and Anthropic's minimal Python `BashSession` class, which keeps one bash process alive, does not include one. When a command hangs, the timeout has to kill the shell and every process the shell started, then restart the session. The class does prepare for this with one `subprocess.Popen` argument:

```python
start_new_session=True,  # own process group: a timeout can kill every child
```

Placing the shell in its own process group lets the timeout you add reach all of its children.